The `rubric` of a `user.define_outcome` event holds the Markdown criteria that a Claude Managed Agents (beta) grader scores against. It cannot be omitted, and its criteria should be explicit and gradeable independently of one another. Two shapes are accepted, inline text or an uploaded file:

```python
"rubric": {"type": "text", "content": RUBRIC_MD}
"rubric": {"type": "file", "file_id": rubric.id}
```

For reuse across sessions, upload the Markdown once through `client.files.upload(...)` and pass the resulting file ID.